A recording studio's booking assistant stores session notes in one folder per band. Its logs show an unhandled exception: an edit request pointed at `/memories/bands`, a folder, and the code tried to open it as text.

The assistant uses the Claude API memory tool with `claude-opus-5-6`, so the studio's own handler runs each command. The two editing commands, `str_replace` (swap text in a file) and `insert` (add text at a line), treat a directory path the same way as a missing file: both cases get a "file does not exist" error. The recommended strings differ slightly by command:

- `str_replace`: `Error: The path {path} does not exist. Please provide a valid path.`
- `insert`: `Error: The path {path} does not exist`

Checking that the path is an existing file before editing covers both cases. The message goes back in a `tool_result` block with `is_error` set to `true`.